Needing Claude API version `2026-10-21` from a Java service comes down to which release of the SDK is in the build file. API versions in the Anthropic Java SDK change with the major version, so the question is which major release adopted this one. The answer is version 3.0.0 of `com.anthropic:anthropic-java`, which was the first to use it. Anthropic's guide "Migrating to API version 2026-10-21" explains how to carry out that upgrade.